"Find best-fit talent, get verified contact details, and see who may be open to a move." That sentence is the description given for a recruiting plugin in the Claude marketplace on claude.com. It covers identifying suitable candidates, obtaining verified ways to contact them, and seeing which people might consider changing jobs. The plugin described this way in its own listing is Lusha Talent Sourcing.